A podcast platform turns episode transcripts into show notes with a Go worker. The team assumed every call to Claude ends within ten minutes, and wondered why nothing stopped a streamed response that ran longer.

The Anthropic Go SDK has two default limits, and both apply per attempt. A non-streaming Messages request times out after 10 minutes. For every Claude API request, the default HTTP client waits at most 10 minutes for the response headers. Neither limit bounds how long a stream lasts in total. To cap a whole call, the worker passes a context that has a timeout:

```go
ctx, cancel := context.WithTimeout(context.Background(), 5*time.Minute)
defer cancel()
```

That `ctx` goes in as the context argument of the call, as in `client.Messages.New(ctx, ...)`, and it sets the deadline for the call as a whole.